**A timetable function that gets used for fare questions**

A regional bus company's assistant, built on `claude-haiku-5-5`, has a lookup labelled only "Bus info." Passengers ask about ticket prices, the lookup gets called, and it returns departure times. The developer is about to add keyword filters.

The better place to work is the tool's `description` in the Claude API `tools` parameter. An extremely detailed description is by far the most important factor in tool performance. It should cover what the tool does, when it should and shouldn't be used, what each parameter means and how it affects behavior, and any caveats or limitations, such as information the tool does not return. The target is at least 3–4 sentences, and more for a complex tool.

```json
"description": "Returns the next scheduled departures from one bus stop. Use it when a passenger asks when a bus leaves. Do not use it for fares or ticket questions. The stop parameter selects which stop's departures are listed. It does not report live delays."
```